**Q: About to hand my Agent Skill to another team. What should I check about packages and paths first?**

Start with dependencies. Every required package should be listed in the Skill's instructions and verified as available in the code execution environment. Availability depends on the platform: claude.ai can install packages from npm and PyPI and pull from GitHub repositories, while the Claude API has no network access and no runtime package installation.

Then check paths. All of them should use forward slashes, with no Windows-style backslash paths anywhere in the Skill. Write `scripts/fill_form.py`, not `scripts\fill_form.py`. Searching the Skill's files for backslashes is a quick way to spot leftovers.